**Q: When Claude asks my app to type some text on the desktop, there's no real output. What do I put in the result? Sorry if that's a beginner question!**

Just `OK`. In Claude's computer toolset (`computer_toolset_20260801`), each action is a member tool, and your application answers each call with a `tool_result`. Two members need an image in that result: `screenshot` and `zoom`. For all the others, including `type` and `left_click`, the text `OK` is enough, so you don't have to capture and attach a picture of the screen. You do still send a result for every call, in the next `user` message, and each result echoes `"toolset_name": "computer"` whether it holds an image or only `OK`.